**Anthropic can't reach our Idira SWA issuer from outside our network. Can I still use `discovery` mode for Claude API federation?**

No, `discovery` mode depends on a public issuer. Anthropic has to be able to fetch the public keys of your Idira Secure Workload Access (SWA) trust domain, and you can test that by requesting the OpenID Connect (OIDC) discovery document from outside your network with no credentials. If the issuer isn't reachable, Workload Identity Federation has other JWKS source modes, which are alternative ways to give Anthropic your public keys. Use one of those for the federation issuer.